**Where do the `apikey_...` and `wrkspc_...` values for a filter come from?**

Narrowing a token or cost report to one key or one workspace requires its ID, a string like `apikey_...` or `wrkspc_...`. Someone preparing a single query for Claude Platform's Usage and Cost Analytics API (beta) can look the value up by hand in the Claude Console. A script that builds its filters programmatically can call an endpoint instead: List Workspaces for workspace IDs and List API Keys for key IDs.